Marcus manages a mobile app team whose day runs through Slack and an issue tracker. The last tool he introduced failed because it required everyone to open yet another window. Before he proposes a new coding platform, he wants to know whether his colleagues can stay where they are.

The Claude Marketplace listing for Grok Build, an AI coding platform, speaks to that worry directly. It says the product works where a team already works and integrates with the tools it already uses, naming desktop, mobile, Slack, and the issue tracker the team already lives in. The listing then makes a broader claim: "If it's in your toolchain, Grok Build can use it." Slack and the issue tracker, the two places Marcus cares about most, both appear among the named surfaces, while the wider promise is the listing's own statement.